Support for thinking titles on Amazon Bedrock's `bedrock-runtime` endpoint comes with a caveat for four older models. Claude Opus 4.6, Claude Opus 4.5, Claude Sonnet 4.6 and Claude Haiku 4.5 are listed as beta on the Messages API for these streamed status lines, which say what the model is working on while it thinks. On that endpoint, though, Claude 4.6 and earlier models might reject the `thinking-display-titles-2026-12-01` header with a 400 error. When that happens, omit the header and use another display value.